The container behind a board-game rules assistant has no route to the internet at all, yet the agent keeps citing fan forums in its answers. The developer, who runs the agent's tools on her own server, suspects a leak in the network setup.

The network is fine. In Claude Managed Agents, a `self_hosted` environment runs bash, file operations and code locally, but `web_search` and `web_fetch` are the exception. Anthropic's servers run those two tools whether the environment type is `self_hosted` or `cloud`, so their traffic does not originate in her container, and its network rules have no effect on them.

The controls live in the agent toolset. If the assistant should rely only on the rulebooks on disk, she turns both tools off there. If it may consult publishers' sites, she lists them in `allowed_domains`. To exclude only particular forums, she uses `blocked_domains`.